**Keeping a "linked" badge accurate in a product**

A product that shows customers their link status can drift out of date, because a customer can disconnect on Anthropic's pages at any point and the developer receives neither an email nor a webhook event. Keeping the status current means checking whether each customer remains linked, at a frequency the team chooses. This gap is among the things an app can't see in Linked billing, the beta Claude Platform feature that bills an app's usage to a customer's Claude organization.